Linting, testing, simulating and formatting VCL code for Fastly projects are the tasks of one tool covered by the Fastly Agent Toolkit, the six-skill plugin that Fastly lists in the Claude plugin marketplace. A coding agent doing that work with the plugin draws on the skill for this tool, which is named Falco.